An operations manager at an insurance broker reviews a prototype that a contractor based on a tutorial. The tutorial had only a handful of tools, and her company has about 900. She asks whether the design must be rebuilt for the real catalog.

The tutorial is the Claude Cookbook recipe "Tool search with embeddings", written in Python with `claude-sonnet-5-5`. It demonstrates semantic tool search, in which Claude gets one `tool_search` tool that returns relevant capabilities on demand, using a library of 8 tools in two categories, Weather and Finance. The set is small purely for demonstration clarity. The same semantic search approach scales without modification to libraries with hundreds or thousands of tools. For her 900 tools, the contractor keeps the approach and fills the tool library with the company's own definitions.